**Timing a scrolling sign while text streams in**

A cinema's LED marquee scrolls announcements as Claude writes them. The developer times every push to the sign with a small OpenTelemetry span (a timed record of one operation) inside the loop that reads the stream. In the trace viewer, those spans line up next to the Claude request, although the developer expected them beneath it.

This is how Anthropic SDK tracing works for streams. Any span that you start while reading a stream is a sibling of the SDK's `anthropic.messages.create` span and never its child.

To see one announcement as a single unit, start a span of your own before the SDK call and end it after the read loop finishes. Because it covers both the call and the loop, the request span and the sign-update spans are grouped under it.